**When Claude Code can't confirm that an MCP server was added**

After you add a Model Context Protocol (MCP) server to the `user` or `local` scope with `claude mcp add` or `claude mcp add-json`, Claude Code reads `~/.claude.json` back to verify the result. If that read fails, the outcome is unknown, because the new entry could be in the file or missing from it. Claude Code states the cause, for example `EACCES: permission denied`, in parentheses following the words `to confirm the change`. For a server named `example`, the message begins `MCP server "example" may not have been saved`.